**Memo to the platform team: can we enable refusal handoff in our deployments?**

*Request.* Product wants a second model to finish turns that Claude refuses midway. On Claude Platform, this comes with Resumable Messages.

*Status and terms.* The feature is in beta and requires the beta header `resumption-2026-10-08`. It is provided under our agreement with Anthropic, such as the Commercial Terms of Service, together with the Beta Services section of the Service Specific Terms.

*Platforms.* Every listed platform offers it in beta.

| Platform | Restriction |
| --- | --- |
| Claude API | None listed |
| Claude Platform on AWS | None listed |
| Microsoft Foundry | None listed |
| Claude Models on Google Cloud (Anthropic managed) | None listed |
| Claude Models on Google Cloud (Google managed) | None listed |
| Amazon Bedrock | Not in AWS GovCloud |
| Amazon Bedrock (bedrock-runtime) | InvokeModel only, not Converse; not in AWS GovCloud |

Any of our bedrock-runtime services that call Converse would have to move to InvokeModel first.

*Models.*

- Fable: `claude-fable-5-2`, `claude-fable-5-1`, `claude-fable-5`
- Mythos: `claude-mythos-5-2`, `claude-mythos-5-1`, `claude-mythos-5`
- Opus: `claude-opus-5-6`, `claude-opus-5-5`, `claude-opus-5`, `claude-opus-4-8`
- Sonnet: `claude-sonnet-5-6`, `claude-sonnet-5-5`, `claude-sonnet-5`
- Haiku: `claude-haiku-5-5`

*Effect on existing code.* Once a request enables Resumable Messages, its refusal rules govern two situations: a response with a `refusal` stop, and any request using server-side fallback. Our handlers were written against the general "Refusals and fallback" guidance. Wherever that guidance differs from the Resumable Messages rules, the Resumable Messages rules take priority, so both code paths need review before we add the header.